Two project files in the same Claude Enterprise organization can have search indexes under different keys. Say one was indexed a month before the organization added its key and hasn't changed since. Its indexed content remains under Anthropic's key until an update or a deletion. The other was edited a week after the key was added, well past the period of up to a day that the key needs to take effect, so it's indexed under the organization's customer-managed encryption key (CMEK). Chats follow the same rule.